**Two of our product teams each have their own Anthropic organization but share one Google Cloud project. Can both link that project for Claude user profiles?**

Not through the Verification Portal. Once a Google Cloud project is linked to one organization, the portal refuses to link it to a second. The same rule covers AWS accounts used for Amazon Bedrock. The link is what connects a project that sends user profile IDs to Claude Models on Google Cloud (Google managed) with the organization that creates those user profiles.

If the existing link points at the wrong team's organization, contact your Anthropic account team to move it. Neither team can unlink the project on its own.